# Decision guide: which failures get `is_error` in a Claude fan-out agent

An agent on the Claude API answers each `tool_use` block with a `tool_result`, whose `is_error` flag marks a failed call. Anthropic's Python orchestration mode example (`claude-opus-5-6`), in which a Workflow tool sends subtasks to parallel subagents, sets that flag only for some problems and describes the others inside a normal result.

| Situation | Content returned | `is_error` |
|---|---|---|
| Response stopped at `max_tokens` while holding tool calls | `cut off at max_tokens, so not run` | true |
| Unrecognized tool name | `unknown tool: <name>` | true |
| Workflow called with no usable subtasks | `Workflow error: no usable subtasks were provided.` | true |
| One subagent raised an exception | `(subagent failed: <ErrorType>: <error>)` in that agent's slot | false |
| More subtasks than `MAX_TOTAL_SUBTASKS` | results, prefixed by a note | false |

The first three rows are calls in which no work ran. In the `max_tokens` case the calls are skipped, each still gets its own result, and the loop continues.

The last two rows are partial successes. `run_one` catches any exception from a subagent so that one failure cannot end the run. For overflow, the note states how many subtasks were dropped and says to rerun them in a follow-up Workflow call. `MAX_CONCURRENT`, the separate cap on simultaneous subagents, drops nothing.

Dispatch is by name, and all results return in one user message:

```python
match block.name:
    case _ if response.stop_reason == "max_tokens":
        output, is_error = "cut off at max_tokens, so not run", True
    case "Workflow":
        output, is_error = run_workflow(self.model, block.input.get("subtasks", []))
    case "bash":
        output, is_error = handle_bash_block(block)
    case _:
        output, is_error = f"unknown tool: {block.name}", True
tool_results.append({"type": "tool_result", "tool_use_id": block.id,
                     "content": output, "is_error": is_error})
```

`handle_bash_block` executes model-written commands on the local machine with no sandbox, so add sandboxing before going beyond local experiments.